**A changed file that no approval rule applies to**

A pull request may change a file for which no rule in the Claude Approvals policy applies. What resolves this is a rule that has no `if` and covers that file, so request one from the maintainer of `.claude/approvals.yml`. After the rule has merged, the check needs a rerun. The **Claude Approvals** check flags the gap either by quoting the file's name after **No rule applies to** or with the title **No rule applies to a changed file**.